A freelance translator named Tomasz spends the first hour of each day on chores: reading overnight mail, hunting for an old thread with an agency, drafting replies, and checking which deadlines fall this week. He works on a Mac and wants to know how much of that routine he could hand to Claude.

Airmail MCP, listed as a plugin in the Claude marketplace, connects Claude to the Airmail email client for macOS. According to the listing, the connection covers three areas:

- **Email:** read, search, compose and organize messages.
- **Calendars and reminders:** manage both.
- **Contacts:** search them.

Each of Tomasz's chores fits one of these areas. The old agency thread is an email search, the replies are composing, and the deadlines are calendar and reminder work. For contacts, the listing names searching as the capability. The client it connects to is the macOS one, which matches his machine.